"Customers" is a group of three skills in the sales plugin of Anthropic's knowledge-work-plugins repository. The `customer-health` skill runs a health check on a customer and prepares a QBR (quarterly business review), covering relationship, engagement, risks and value delivered. The `customer-voice` skill pulls direct, attributed customer quotes on a topic from call transcripts and email. The `renewal-radar` skill lists upcoming renewals with timing, risk and uplift potential.